A dropped connection and a completed turn can look the same to TypeScript code that follows a Claude Managed Agents (beta) session, because the SSE stream can fail or simply stop with no error while the agent still has work left. The state of the connection is therefore no evidence of completion, and in both cases the client has to reconnect. Proof that the turn is finished comes from a status event: either `session.status_idle` whose `event.stop_reason.type` is not `requires_action`, or `session.status_terminated`.